Four app types are sketched for developers using the Zoom Video SDK with React Native: branded mobile collaboration, telehealth or support, a companion for creators and live events, and field collaboration for enterprises. The list comes from `high-level-scenarios.md`, a React Native concepts file in the Video SDK skill of the Zoom Plugin. That plugin is built by a partner for Claude and is published under `partner-built/zoom-plugin` in the GitHub repository anthropics/knowledge-work-plugins.